A request to Claude on Google Cloud's Agent Platform falls into a region according to the Google endpoint it is sent to, and the beta Google-managed data controls of the Claude API set keys and buckets for each region. Calling `asia-southeast1` puts a request in `sg`. The EU multi-region endpoint, or the regional endpoint of any `europe-` location, maps to `eu`. The US multi-region endpoint, or the regional endpoint of any `us-` location, maps to `us`. Traffic to the global endpoint counts as `global`, no matter where Google serves it. More regions may be added by Anthropic.